**Letting go of the left button in the Claude beta browser toolset**

Once the left mouse button has been pressed and held with `left_mouse_down`, a custom drag in the Claude beta Messages API's browser toolset still needs a step that lets the button go. That release happens at a coordinate in the browser viewport. The action responsible is named `left_mouse_up`, and the type describing its input is `BetaBrowserLeftMouseUpInput`.